On a Windows machine lacking Git for Windows, a hook that has no `shell` field and no `args` field still needs something to execute it. The same holds for hooks in Claude Desktop on 3P tasks, which execute on the device rather than inside the virtual machine. In both cases Claude Code hands the hook, an action triggered at a set point in a session, to PowerShell.